The card is on the screen, but it carries an **Ineligible** badge. A developer who maintains a code-review bot for a software company's own engineers wanted to move the bot's long-running workspace, which is on **Legacy ZDR**, onto the newer safeguards setup.

On Claude Platform on AWS, an organization with a Legacy Zero Data Retention (ZDR) arrangement has to create a new workspace to use Enterprise Frontier Safeguards (EFS), which is in beta. The Claude Console marks the **Enterprise Frontier Safeguards** card **Ineligible** for any existing workspace on **Legacy ZDR**, so that workspace can't be switched over there.

The developer creates a fresh workspace and selects the **Enterprise Frontier Safeguards** card during creation. The bot's real traffic stays on the existing workspace in the meantime. It moves only after he finishes checking the new setup, which involves sending test requests with no sensitive data and confirming that the workspace uses his bucket.